# Worked example: reading an organization and its keys with the Anthropic Rust SDK

A Rust developer wants a command that fetches the organization, lists its two kinds of key, and validates one external key. All of these calls are in the beta namespace of the Anthropic Rust SDK (anthropic-sdk-rust), starting from `client.beta().organization()`. The arguments below stand for params structs of the types shown in the comments.

```rust
// OrganizationRetrieveParams -> BetaOrganization
client.beta().organization().retrieve(org_params).await

// ApiKeyListParams -> Page<BetaApiKey>
client.beta().organization().api_keys().list(api_key_params).await

// ExternalKeyListParams -> Page<BetaExternalKey>
client.beta().organization().external_keys().list(ext_params).await

// ExternalKeyValidateParams -> ExternalKeyValidateResponse
client.beta().organization().external_keys().validate(validate_params).await
```

The first call goes to `GET /v1/organizations/me`. The two listings go to `GET /v1/organizations/api_keys` and `GET /v1/organizations/external_keys`. The last call is `POST /v1/organizations/external_keys/{external_key_id}/validate`, and it answers with its own response type rather than a `BetaExternalKey`.

Suppose the developer later extends the command to manage keys. The two accessors allow different things. For API keys, the other methods are `retrieve(ApiKeyRetrieveParams)` and `update(ApiKeyUpdateParams)`, a GET and a POST on `/v1/organizations/api_keys/{api_key_id}` that each return `BetaApiKey`. Creating or deleting an API key is not offered on `api_keys()`.

External keys have a fuller set. `create(ExternalKeyCreateParams)` posts to `/v1/organizations/external_keys`. The path `/v1/organizations/external_keys/{external_key_id}` serves `retrieve(ExternalKeyRetrieveParams)` as GET, `update(ExternalKeyUpdateParams)` as POST and `delete(ExternalKeyDeleteParams)` as DELETE. Create, retrieve and update return `BetaExternalKey`, whereas delete returns `ExternalKeyDeleteResponse`.